Whether a member can use Claude Code under usage-based Claude Enterprise pricing depends on that member's seat type. Someone on a Chat seat has no Claude Code access. Anyone who needs the tool has to be on one of the two seat types that come with it, namely the Claude Enterprise seat or the Chat + Code seat.